Every run of a crossword-publishing tool writes one closing log line, and for the puzzles that came out unfinished that line gives no cause. The Rust code prints the stop reason and exits its loop over a Claude Managed Agents (beta) session.

The explanation is in a second field. In the Rust SDK, the `SessionStatusIdle` event has both `stop_reason` and `stop_details`. The first is read with `idle.stop_reason.kind()`. The second is optional, and when it is present its `kind()` names why the session stopped early, such as a refusal. Read `stop_details` ahead of the `break`, or the cause never reaches the log.

```rust
// Event is BetaManagedAgentsStreamSessionEvents
Event::SessionStatusIdle(idle) => {
    if let Some(details) = &idle.stop_details {
        eprintln!("Stopped early: {}", details.kind());
    }
    if idle.stop_reason.kind() != "requires_action" {
        println!("Stopped: {}", idle.stop_reason.kind());
        break;
    }
}
```

The `"requires_action"` test stays in place, since an idle event with that reason does not end the turn.